Placing a database schema or a guide like `FORMS.md` in a directory does not by itself put it in Claude's context. With Agent Skills on Claude Platform, access depends on a reference to the file. Claude first reads the Skill's main instructions, and when those mention another file, it follows up with additional bash commands to read that one too. The instructions that supply these pointers are the body of `SKILL.md`.